Taking on more complex client needs and product development without scaling headcount in the traditional way improves unit economics for a growing company, and Anthropic's case study credits one Claude Enterprise customer with doing so. It also calls the firm's AI-first operating model a competitive advantage in client pitches. Its chief executive was especially pleased that junior employees delivered impact beyond their traditional role boundaries. "Claude has changed what's possible for a company our size," said that executive, Charlie Tafoya of Chronograph.